Updating a user on Zoom's SCIM2 endpoints calls for `PUT /scim2/Users/{userId}`, because PATCH on that same path is the operation that deactivates the user. Groups work differently: the update operation for a group is `PATCH /scim2/Groups/{groupId}`. This split in methods between users and groups belongs to the Zoom SCIM2 API, as inventoried by the Zoom Plugin for Claude in Anthropic's knowledge-work-plugins repository.

```
PUT    /scim2/Users/{userId}
PATCH  /scim2/Groups/{groupId}
```